The head of operations at a credit union has a list of ten jobs that an AI agent might take on, and nobody on his team has put one into live use before. He wants to know how much to attempt at the outset.

Anthropic's financial services guide to building autonomous AI agents points him to the single-agent deployment model, one of its architecture patterns for institutions implementing Claude in Bedrock. This pattern focuses on one specific use case, and the guide calls it perfect for a first production agent. Its advice is direct: "Start here to prove value before scaling." In practice, he chooses one job from his list, deploys a single agent for it, and uses the results to show value before his team expands to anything larger.